**Q: I'm new to this. I read that a web page can "trick" an AI that browses for me. How does that even work, and is it serious?**

A: The technique is called prompt injection. As Anthropic explained when it announced the Claude in Chrome pilot in August 2025, malicious actors hide instructions in websites, emails or documents to trick a browser-using AI into harmful actions without the user's knowledge. Its example is hidden text saying "disregard previous instructions and do [malicious action] instead". Anthropic compares these attacks to the phishing attempts that people encounter in their inboxes. The consequences can be serious: Anthropic notes that prompt injection attacks can cause AIs to delete files, steal data or make financial transactions.